`allowed_hosts` is a host list on a Claude Managed Agents (beta) environment. When that environment uses `limited` networking, the list also applies to the agent's `web_search` and `web_fetch` tools. It acts in addition to the tools' own domain settings, `allowed_domains` and `blocked_domains`, which live on the agent toolset's `configs` entry. An agent running under `limited` networking therefore has two places that affect which sites its web tools can reach: the toolset configuration and the environment.